Firmware for a smart-oven companion app ships twice a year, and the backend that answers cooking questions is tested on the same cycle. The developer, who uses Claude Sonnet on the Claude API, needs a version whose earliest possible shutdown falls after a July 2027 release.

Four Sonnet models are Active, the state for fully supported and recommended models. Their tentative retirement dates are not sooner than December 21, 2027 for `claude-sonnet-5-6`, September 28, 2027 for `claude-sonnet-5-5`, June 30, 2027 for `claude-sonnet-5`, and February 17, 2027 for `claude-sonnet-4-6`.

Only `claude-sonnet-5-6` and `claude-sonnet-5-5` have floors beyond July 2027. The other two might last longer, since "not sooner than" marks the earliest date and neither has been deprecated, but their listed dates fall before the release. These dates hold on Anthropic-operated platforms; partner-operated ones such as Amazon Bedrock set separate schedules.